**Decision guide: what Claude is told to do when NCR information is missing**

Several rules in the ncr-writeup skill, from Anthropic's Claude for Manufacturing plugin, cover gaps in the evidence for a nonconformance report (NCR).

**The drawing, spec or clause cannot be located.** Flag the NCR as blocking and list what was searched. Asserting a requirement is never allowed. Because the whole chain gates on the requirement citation, the skill regards blocking as normal and correct; `reference/requirement-citation.md` covers the step.

**The suspect quantity was widened but includes only countable parts.** Treat it as a floor. Set `qty_suspect_is_minimum` and put "at least" before the number wherever it appears.

**Nobody recorded how many parts were found.** Leave `qty_found` null and supply `qty_found_reason` instead of a number.

**The consolidated workbook has no `inventory` tab.** Do not conclude that on-hand stock is zero. Ask location by location, or consult the ERP or an inventory export, and mark each answer unverified until confirmed.

**No quality library can be searched.** Write "no searchable history available" rather than staying silent.

**Earlier NCRs exist, but no CAPA (corrective and preventive action) records do.** Report both facts. `prior_ncrs_found` gives the count, and the line states that whether a fix held cannot be judged.

**Customer locations are unchecked and shipment is plausible.** Signs of plausibility include orders for the suspect parts promised before today, or a customer named on the NCR. An escape, meaning suspect parts reaching a customer, is then possible and has not been ruled out. Set `escape_possible`, keep `escape_detected_at` null, draft the customer notification marked conditional on the shipment check, and list that check as an action with an owner to fill.